`sync_status` gives the outcome of a plugin marketplace's most recent synchronization in the Claude Enterprise Plugins API. Besides `success` and `in_progress`, it has four failure values: `failed_content`, `failed_transient`, `failed_auth` and `failed_limits`. The field is `null` until a synchronization is first attempted. A marketplace whose `source` is `manual` never has such an attempt, so its `sync_status` is always `null`.